**The nine list tools of the Demographic and Health Surveys MCP**

The Demographic and Health Surveys (DHS) MCP, a Model Context Protocol integration on the Claude marketplace, provides 14 tools for working with the DHS Program's public aggregate-indicator API. Nine of the 14 are listing tools, recognizable by the shared `list_dhs_` prefix in their names:

```
list_dhs_countries
list_dhs_surveys
list_dhs_indicators
list_dhs_tags
list_dhs_survey_characteristics
list_dhs_datasets
list_dhs_publications
list_dhs_geometry
list_dhs_data_updates
```

The other five tools have names that begin with `search_`, `get_`, or `resolve_`.